**Why does Anthropic's ZDR lockdown example target an ARN while the provisioning example uses `"*"`? Looks inconsistent for Claude Platform on AWS.**

They do different jobs. The Zero Data Retention (ZDR) feature lockdown is a `Deny` on `CreateBatchInference` and `CreateFile`, meant to restrict one workspace, so it is bound to that workspace's ARN. Since it only denies, it needs a companion Allow policy such as `AnthropicInferenceAccess`.

The provisioning-automation policy is an `Allow` that gives a CI/CD role `CreateWorkspace`, `GetWorkspace`, `ListWorkspaces`, `UpdateWorkspace` and `ArchiveWorkspace`, with no inference permissions. It uses `Resource: "*"` because `CreateWorkspace` and `ListWorkspaces` are account-scoped, and a workspace ARN has no effect on them.